Citations and structured outputs are mutually exclusive in a Claude API request: combining them returns a 400 error. Structured outputs is the feature that holds Claude's response to a JSON schema. Web search is a separate matter. On Claude Opus 5.6 and Claude Sonnet 5.6 it works alongside structured outputs, with the limitation that the resulting JSON carries no citations.